**Isn't naming the branch in every prompt redundant?**

The permitted branches already live in `git.allowed_push_refs`, so I figured a self-hosted Claude Managed Agents server hands that list to the agent when the session begins.

**Answer:** It doesn't hand it over up front. The server names the allowed branches to the agent only after it has refused a push. Until that happens, your prompt is what tells the agent where the work should go, so state the branch explicitly. If your settings allow `refs/heads/agent/`, a line such as this does the job:

```text
Fix the failing tests and push your changes to the branch agent/fix-tests.
```

Pick a name that your allowed entries match, since `main` wouldn't be permitted under that entry.